**Why would one browser extension need three export jobs?** A teammate's plan for Claude in Chrome has three and it looks redundant.

Your teammate has it right. Claude in Chrome lets users talk to Claude in a side panel, and the Compliance API (Claude Enterprise) files each conversation by how it ran:

- **Local session endpoints**, `product_surface` `claude_in_chrome`: on the user's machine, in the classic side panel or from a scheduled shortcut (a saved prompt that runs on a schedule).
- **Remote session endpoints**, `product_surface` `cowork_remote`: in the side panel as a Cowork session in the cloud.
- **Chat endpoints**: in the side panel as a chat in the unified Claude experience.

An organization can have more than one kind, so export all three.